A startup's head of engineering is estimating how long an ambitious feature will take and wonders whether language models change the usual math for small teams. Eric Pelz, Head of Technology for AI at Asana, described his company's experience in Anthropic's customer story, which says the partnership with Anthropic accelerated Asana's AI capabilities. Pelz said: "What's cool about AI now is doing things we thought would require years of engineering effort, in just a few weeks with a small team; it's catalyzed how fast we can build features to help our customers." The claim is Pelz's account of Asana's own work, where Claude powers the Asana AI offering.